`lisi.ilisi_graph` and `lisi.clisi_graph` are the two functions that the scvi-tools skill's sysVI reference (bio-research plugin, `anthropics/knowledge-work-plugins`) calls to compute LISI (Local Inverse Simpson's Index) scores. The first gives batch LISI and takes `batch_key="system"`. The second gives cell type LISI and takes `label_key="cell_type"`. Both use the `X_integrated` representation, and the mean of each result is printed.

```python
from scib_metrics import lisi

batch_lisi = lisi.ilisi_graph(adata, batch_key="system", use_rep="X_integrated")
ct_lisi = lisi.clisi_graph(adata, label_key="cell_type", use_rep="X_integrated")

print(f"Batch LISI: {batch_lisi.mean():.3f}")
print(f"Cell type LISI: {ct_lisi.mean():.3f}")
```